**How many different ports do I need to track for an MCP tunnel in Claude Enterprise?**

One fixed port, plus whatever your own routes specify. TCP 443 covers the connections to Anthropic (the relay hostnames `elm.relay.anthropic.com` and `maple.relay.anthropic.com`, and `api.anthropic.com`), the connections to the registry (`us-docker.pkg.dev` or your own mirror), and cosign's verification traffic to `us-docker.pkg.dev` and `tuf-repo-cdn.sigstore.dev`.

The single variable is the runtime hop from `mcp-proxy`, the tunnel stack's proxy, to your MCP servers. Its port and protocol are whatever you configured in your routes, so read those values from your route configuration when you write that rule.